How many tokens per minute can fast-speed traffic to the Claude API use at most? The answer comes as two numbers, because input and output are reported separately, and both arrive as headers on the response. For the per-minute ceiling on fast mode input tokens, read `anthropic-fast-input-tokens-limit`. For the ceiling on fast mode output tokens, read `anthropic-fast-output-tokens-limit`.